A warehouse robotics team wants Claude to send correctly typed arguments to its `move_pallet` function. While drawing a diagram of the system, an engineer asks whether the description of the function's parameters lingers on the API side after a request finishes, and for how long.

The feature they need is strict tool use on Claude Platform, enabled by setting `strict: true` on a tool definition. The API compiles the tool's `input_schema` (the JSON Schema for its parameters) into a grammar and temporarily caches the schema for up to 24 hours since its last use.

The period is measured from the most recent use, not from the first request. If the final `move_pallet` request of the week goes out at 6 p.m. on Friday, the schema can stay cached until 6 p.m. on Saturday at the latest.